Each time Sunita adds a Claude model to her fintech startup's LLM gateway, the service that forwards requests to the provider, she posts the new name in chat for developers to copy. She would prefer that Claude Code list the gateway's models by itself.

`CLAUDE_CODE_ENABLE_GATEWAY_MODEL_DISCOVERY` is the environment variable for this. With it, Claude Code queries the gateway's `/v1/models` endpoint at startup and adds returned IDs to the `/model` picker, where developers choose a model.

A filter applies: the IDs that get added are those containing `claude` or `anthropic`, so Sunita should check how her gateway names its models. Serving `GET /v1/models` is optional for a gateway, so she includes the variable only if hers serves that endpoint and she wants developers' pickers populated from it. Model discovery treats any redirect as a failure.